# Growth and renewal of a long-lived memory store

Over months of use, a memory store accumulates duplicates, fragments and notes that no longer apply. Memory stores are the beta mechanism through which Claude Managed Agents keep information between sessions, and each one is limited to 10,000 memories. Managing growth comes down to who may write, what gets removed and when a successor store takes over.

The first control is access. A session attaches a store as either `read_only` or `read_write`. Sessions that only consult shared reference material have no need for `read_write`. When write access is limited to sessions that really add memories, the origin of a store's growth is easier to find.

The second control is reduction, best applied before the limit is reached. Pruning removes stale or redundant memories one at a time with `DELETE /v1/memory_stores/{memory_store_id}/memories/{memory_id}`, which is `client.Beta.MemoryStores.Memories.Delete()` in Go and C# and `client.beta.memoryStores.memories.delete()` in TypeScript. Condensing uses a dreaming session, which consolidates fragmented content. The two differ in where the result lands. Pruning changes the existing store, whereas dreaming writes to a separate, new output store and doesn't modify the original. Sessions gain nothing from dreaming until they are switched to the output store, after which the original can be archived or deleted.

The third control is succession. A store that has grown beyond its useful scope can stay available as `read_only` while a fresh store, attached to the same session, receives new content. The agent reads from both and writes only to the newer one.

One platform condition affects attachment: on Claude Platform on AWS and on Claude Models on Google Cloud (Anthropic managed), sessions on self-hosted environments can't use memory stores.